**Baseline research-agent run on a 200K-token window**

The baseline run in the Claude Cookbook's context engineering guide (March 20, 2026) was a research agent that read files and took notes with no context management. Its recorded token counts were clipped at the turn where context first passed 200K, without a new agent run, to show what an earlier Claude model with a 200K-token window would have seen. In that view the agent completed 3 turns before the API would have rejected the next request. Its last successful context was 168,242 tokens, with 8 file reads attempted and 2 notes taken.